The reg-gap-analysis skill in the ai-governance-legal plugin (Anthropic's anthropics/claude-for-legal repository) has an early exit. If a regulation clearly does not apply, Claude is told to stop and say so directly: "Doesn't apply. Here's why: [reason]. No action needed." The listed grounds are wrong jurisdiction, being below the threshold, wrong sector, or a builder/deployer distinction (developing an AI system versus using one) that takes the company out of scope.